**The login never starts**

Tomás maintains a remote MCP server for a library catalog, and patrons use it in Claude as a connector. When someone without a session calls it, his server answers `200` with a polite "please log in" message and a `WWW-Authenticate` header, the HTTP header that announces an authentication challenge. No sign-in ever begins in Claude.

The status code is the cause. Claude's OAuth client requires a `401` response to start sign-in, and Claude ignores a `WWW-Authenticate` header that arrives on a `200` response. This is one of the places where Claude is stricter or more specific than the MCP authorization specification.

Tomás changes the server so that a request that needs sign-in gets `401` instead of `200`. The rule is the same in claude.ai, Claude Desktop, Claude mobile, Claude Code and Cowork.